**Claude Haiku 5.5 refusals: the cost and freedom of your own retry**

Claude Haiku 5.5 issues no fallback credit when it declines a request, so there is no credit token to attach to a second attempt. Your own retry therefore pays the full price of writing the new model's cache. Because it carries no token, that retry may go to any model. Some models can read the thinking blocks that Claude Haiku 5.5 produced, and when the chosen model is one of them, leave the earlier blocks in the request.